**Adding a file to a Managed Agents session from PHP: does `$client->beta->sessions->resources->add()` still need a type?**

It doesn't. In Anthropic's PHP SDK for Claude API version 2026-10-21, the `type` argument of this beta method defaults to `'file'`, so you can leave it out. If you do pass it, it takes only the string now, not an enum case. The same holds for `withType()` on classes whose required type has one possible value.

That default doesn't extend to requests you write as plain PHP arrays. Those don't change in the upgrade, and they still need their `'type'` key, so keep it when you clean up the rest of your code.